`roles/claude.user` is the IAM role that the calling identity needs on the Google Cloud project in order to use Claude Models on Google Cloud (Anthropic managed). Grant it with this command, substituting your project ID and Google account:

```bash
gcloud projects add-iam-policy-binding \
  my-project-id \
  --member="user:you@example.com" \
  --role="roles/claude.user"
```

The command requires permission to change the project's IAM policy. If you lack that permission, ask your admin to run it for your account.